**One home for retry and timeout settings, at two levels**

Retry counts and timeouts for Claude calls in PHP can be chosen once for a client or separately for an individual request. Either way, the Claude API PHP SDK reads them from the same argument, `requestOptions:`. Passing `timeout:` or `maxRetries:` directly to `new Client()` is not supported. Since `'timeout'` alone has no effect, the example puts the time limit on a Guzzle client.

```php
use Anthropic\Client;
use GuzzleHttp\Client as GuzzleClient;

$options = [
    'transporter' => new GuzzleClient(['timeout' => 5.0]),  // seconds
    'maxRetries' => 2,
];

$client = new Client(requestOptions: $options);
// or pass requestOptions: $options to create() or another method
```